Take a custom tool that needs a long time to produce its output, or an approval that waits on a reviewer. In a Rust client for Claude Managed Agents (beta), neither should run inside the loop that calls `stream.try_next()`, because that loop has to keep reading the session's event stream. Where the step goes depends on whether its code blocks. Blocking code is handed to `spawn_blocking`, and other slow tools and approvals are handed to `tokio::spawn`.